Developers who want to find vulnerabilities in a repository and generate patches for them from within Claude Code can use a marketplace plugin built for that purpose. It combines researcher agents with adversarial validation, and it brings to Claude Code the detection and patching capabilities behind Claude Security. The plugin carries that same name, Claude Security, and it is currently a beta release.